# Checklist for building your own evaluation on Claude Managed Agents

Before comparing models with Claude Managed Agents sessions, record the items below. Each one affected Anthropic's internal October 2026 evaluation, which ran 79 scripted tasks five times per model on Claude Haiku 4.5 and Claude Haiku 5.5.

1. **State the grader and the pass rule.** Anthropic used Claude Sonnet 4.6 and passed an attempt only when it marked every checklist line as met. Under that rule, Claude Haiku 5.5 passed 91% to 93% in three runs on October 8 and 9, and Claude Haiku 4.5 passed 63% in one run on October 8. Such rates depend on the grader, so report it beside them.

2. **Compare prompt sizes with each model's caching minimum.** Prompt caching lets repeated prompt content be billed as a cache read, but only for prompts that reach a minimum length. That length is 512 tokens for Claude Haiku 5.5 and 4,096 for Claude Haiku 4.5. In the test, 80% of Claude Haiku 4.5's requests went uncached, all with prompts of about 4,100 tokens or fewer.

3. **Note whether repeated attempts run concurrently.** Sessions running side by side can read each other's cache entries. Anthropic's five parallel attempts per task did. For Claude Haiku 5.5, that lifted the caching factor (cost with all input uncached, divided by cost with caching) to 1.9, from 1.7 with each session priced alone.

4. **Count requests per session.** Caching saves more when tokens are re-read often. Anthropic's sessions had a median of 4 requests, and most input tokens were tool results arriving on the second or third request. They were read from the cache just once or twice, which kept the factor at a low 1.7.